A security reviewer named Tomas is tired of API keys that get pasted into tools, stay valid for years and are forgotten. When a team asks to let Claude call the company's inventory API from Slack, his first question is what secret Claude would end up keeping.

If the company runs an OAuth 2.0 authorization server for its APIs, Claude Tag's authorization server connection answers his concern. No long-lived credential for the company's systems is stored in Claude. Claude shows the server a short-lived identity token, which expires 10 minutes after it's issued, and gets one of the company's access tokens in exchange. Agent Proxy, the Claude Tag component that holds that access token, keeps each one only until it expires.

Tomas can ask an organization Owner, or an admin with full Claude Tag management permission, to connect the server under **Federated agent access** in the Claude Tag admin settings.